**Q: Can I count on the MCP Registry's moderation rules staying the way they are? I'd like to write our publishing checklist once and forget it.**

Plan to revisit that checklist. The maintainers of the official Model Context Protocol (MCP) Registry say they are still learning how best to run it, and they may change the moderation policy in the future. Under the current policy, the registry at `registry.modelcontextprotocol.io` removes only illegal content, malware, spam and non-functioning servers, but that list is not promised to be final. The MCP Registry as a whole is also in preview, so breaking changes or data resets may occur before general availability.